A platform engineer wrote a Claude Code hook that inspects shell commands, and she set its matcher to `Bash`. It behaved well on her own machine, but on a teammate's Windows laptop some commands ran without being inspected.

The teammate's session had the PowerShell tool enabled, and Claude treats PowerShell as the primary shell in that case. Hook matchers use exact tool names, and the PowerShell tool is separate from the Bash tool, so a matcher that names only `Bash` leaves one of the two out. A hook that inspects shell commands should use this matcher:

```
Bash|PowerShell
```

With that value, the hook covers commands from the Bash tool and from the PowerShell tool.